Claude Duet, the proactive work agent from Anthropic that runs on Claude Opus 5.5 by default, changed how often it checks in after its research preview. Anthropic reported that during the preview it occasionally raised things that didn't need the user's attention, or asked too often for approval of routine tasks. The December 2026 release asked about a third less often before starting email, calendar, and document-related work. When Claude Duet does need a decision, it includes a recommendation so that the user can decide quickly.